**`streamHandlerExecutor` on `AnthropicOkHttpClient.builder()`**

`streamHandlerExecutor` tells an Anthropic Java SDK client which executor runs its async stream handlers, and the choice covers the whole client. An async stream from the Claude API keeps one of that executor's threads until the stream ends. For this reason, don't give the same bounded executor to `completionExecutor`, the option for the executor that starts async requests and processes their responses. A few streams could then take every thread and delay all other async calls.

```java
AnthropicClient client = AnthropicOkHttpClient.builder()
    .fromEnv()
    .streamHandlerExecutor(Executors.newFixedThreadPool(4))
    .build();
```